**One of my technologies seems to capture far more of certain cell types than the other does. How can I check that before integrating, and what should I do about it?**

The sysVI batch-correction reference in the scvi-tools skill (bio-research plugin, anthropics/knowledge-work-plugins) checks the cell type distribution per system, a system being a technology such as 10x or Smart-seq2, with a pandas cross-tabulation.

```python
import pandas as pd

ct_dist = pd.crosstab(adata.obs["system"], adata.obs["cell_type"], normalize="index")
print(ct_dist)
```

If the printed distribution is very unbalanced, the reference offers two things to consider. You can subsample to balance it, or you can use the scANVI model with cell type labels to preserve rare cell types.